**How to run a validation review with the Data Analyst plugin**

The validate-data skill checks an analysis for accuracy, methodology and possible bias before it goes to stakeholders, and returns a confidence assessment with suggested improvements. It belongs to the Data Analyst plugin in Anthropic's anthropics/knowledge-work-plugins GitHub repository.

First, install the plugin:

```
claude plugin marketplace add anthropics/knowledge-work-plugins
claude plugin install data@knowledge-work-plugins
```

Second, decide what to submit. The command accepts five kinds of input: a document or report in the conversation, a file (markdown, notebook or spreadsheet), SQL queries with their results, charts with their underlying data, or a description of methodology and findings.

Third, run the command:

```
/validate-data <analysis to review>
```

Fourth, read the result, which the skill's template lays out as a "Validation Report":

```
## Validation Report

### Overall Assessment: [Ready to share | Share with caveats | Needs revision]

### Methodology Review
[Findings about approach, data selection, definitions]

### Issues Found
1. [Severity: High/Medium/Low] [Issue description and impact]
2. ...

### Calculation Spot-Checks
- [Metric]: [Verified / Discrepancy found]
- ...

### Visualization Review
[Any issues with charts or visual presentation]

### Suggested Improvements
1. [Improvement and why it matters]
2. ...

### Required Caveats for Stakeholders
- [Caveat that must be communicated]
- ...
```

The overall rating sits at the top of the report. Each issue carries a severity of High, Medium or Low along with a description of its impact, and each spot-checked metric is marked either verified or discrepancy found. The last heading collects the caveats that must be passed on to stakeholders.